Everything looks green after a rollback at a moving company whose agents build packing lists. The developer's home-made check was to see that the processes had started, and he is about to reconnect the mobile app.

Self-hosted Claude Managed Agents has a more direct test for a restored deployment. After the sandboxes are started, start a session and ask the agent to run a command. The outcome decides what happens to the clients, meaning the apps that were stopped for the restore, such as this mobile app's backend.

If the command runs, start the clients again. If it doesn't, leave them stopped and troubleshoot the deployment. The order is the same on Kubernetes and on Docker Compose: test session first, clients second.